**Server tools: the six members of the group**

Server tools are the Claude API tools that Anthropic's infrastructure runs, which leaves your application with no handler code to write. Six belong to the group: the web search tool, the web fetch tool, the code execution tool, the advisor tool, the tool search tool, and the MCP (Model Context Protocol) connector. You see their results directly. One exception applies: that direct delivery doesn't hold when Claude calls a server tool in the same group of parallel tool calls as a client tool, meaning a tool that your application runs.